**Exa MCP only returns search results, right? It can't pull text from a page I already have the link to?**

That's mistaken, going by Exa's listing in the Claude marketplace on claude.com. The listing says Exa MCP does two things on the web side: it gives you real-time web searches, and it can extract content from any URL. A link you already have falls under the second capability, since the description covers any URL. Exa MCP is the name the listing uses for the Exa connector that can be added to Claude, and both abilities are claims made in that listing's own description.